The Claude SDK method `client.messages.parse()` automatically validates Claude's response against your schema, and it is the recommended way to get structured JSON outputs. Structured outputs hold a Claude API response to a JSON schema. The other route is to call `messages.create()` directly and pass the format yourself, in this shape:

```
output_config: {format: {...}}
```

In Python and TypeScript, `messages.parse()` raises an error when the JSON is cut short, and `parsed_output` is null when `content` is empty.